**Who do the Anthropic Cyber Defender Program Requirements actually cover, and what wins if they disagree with our partner addendum?**

Version 1.0 of the Anthropic Cyber Defender Program Requirements, effective November 16, 2026, applies to organizations approved through the Cyber Verification Program (CVP) to offer managed services or constrained products. Anthropic provides them under Section 9 of the Anthropic Cyber Defender Partner Addendum, and they supplement that Addendum.

If the two conflict, the Addendum controls. There is one exception: the Program Requirements may impose additional or more specific requirements, as long as they don't reduce what you owe under the Addendum. A stricter or more detailed rule in the Program Requirements can therefore still bind you.